Keeping employees from seeing data outside their own region, and deciding which tables each team gets, were two access questions Cyera addressed for its Claude-connected Snowflake data. VP of AI Steve Klementowski said the AI security company answers the regional question with role-level security, which it has implemented. For table access, he said, Cyera organizes the data so that there is one schema for every department.